**Observations that steer a browser use session**

Page text, accessibility trees, screenshots and tab state are what a model such as `claude-opus-5-6` reads in the results of the Claude API's browser use tool (`browser_toolset_20260801`). They determine the next turn. When the task needs more work or information, the model returns further member calls, meaning more browser operations for your application to run. When it has enough, it responds to the user in text.